# Troubleshooting the legacy Claude Enterprise cost report

These entries cover `GET /v1/organizations/analytics/cost_report`, the legacy cost endpoint that needs a Claude Enterprise plan and a key with the `read:analytics` scope. For new work, use `GET /v1/organizations/analytics/cost`.

**The report shows one total per day.** A request that passes only `-d 'starting_at=2026-09-01T00:00:00Z'` through `curl -G` sends a single query parameter, the timezone-aware RFC 3339 start of the range. Everything else takes its default, which means `bucket_width` is `1d` and nothing is grouped. Set `bucket_width` to `1h` or `1m` for finer intervals.

**`model`, `product` and similar fields are null.** Result rows include `claude_tag_category`, `claude_tag_user_id`, `context_window`, `cost_type`, `inference_geo`, `model`, `product`, `rbac_group_id`, `slack_channel_id`, `speed` and `token_type`, but each one is null until you list it in `group_by[]`. Some grouped rows stay null anyway, such as `slack_channel_id` for usage outside Slack. To break cost out by model:

```bash
curl -G https://api.anthropic.com/v1/organizations/analytics/cost_report \
    -H "Authorization: Bearer $ANTHROPIC_API_KEY" \
    -d 'starting_at=2026-09-01T00:00:00Z' \
    -d 'group_by[]=model'
```

Each bucket reports at most its top 100 groups, with no remainder row.

**`requests` became null.** This happens when `group_by` includes `cost_type` or `token_type`. Read the count from an ungrouped response.

**Part of the range is missing.** Look at `has_more`. When it is `true`, repeat the request with the `next_page` value as the `page` parameter and change nothing else.

**A later page returns HTTP 410.** The cursor expired because the underlying data refreshed. Start again from the first page, without `page`.